**After my provisioning job writes a secret into a Claude Managed Agents vault, I want it to confirm the secret shows up. Which two calls is that?**

Both go to one path, `/v1/vaults/{vault_id}/credentials`. A vault holds credentials that Anthropic manages on your behalf, and each credential is an individual secret in it. In the Managed Agents API (beta), your job would send:

```
POST /v1/vaults/{vault_id}/credentials    CreateCredential
GET  /v1/vaults/{vault_id}/credentials    ListCredentials
```

The `POST` adds the secret to the existing vault named by `{vault_id}`. The `GET` lists the credentials that this vault holds, which is where you look for the new entry. With the Python or TypeScript SDK, use `client.beta.vaults.credentials.create` followed by `client.beta.vaults.credentials.list`; the SDK sets the `managed-agents-2026-04-01` beta header itself.